At a robotics startup, engineers share add-ons for their coding assistant in a chat channel, and Olivia, who manages their laptops, cannot say which ones are installed or where they came from. Claude Code calls these add-ons plugins, and plugins are among the paths that can carry session content off a machine. Four managed settings keys restrict this path: `strictKnownMarketplaces`, `disableSideloadFlags`, `syncClaudeAiPlugins` and `syncClaudeAiSkills`.

For visibility, Olivia exports Claude Code's OpenTelemetry events and collects two of them, `plugin_installed` and `plugin_loaded`. The `plugin_installed` event answers her question about origin through the attributes `plugin.name`, `marketplace.name` and `marketplace.is_official`. Claude Code emits only the raw event stream, so any alerting on an unexpected plugin is set up in her SIEM or observability backend.